**I assumed I'd paste an Anthropic API key into a header to stream my Managed Agents session on Amazon Bedrock. A colleague says the request has to be "signed." What does that look like?**

Your colleague is describing what Anthropic's example does. The example call to Stream Events (`GET /anthropic/v1/sessions/{session_id}/events/stream`, in the Managed Agents beta on Amazon Bedrock) carries no Anthropic API key. It authenticates with AWS Signature Version 4, or SigV4, using AWS credentials. In curl, one option turns on the signing:

```bash
--aws-sigv4 "aws:amz:$AWS_REGION:bedrock"
```

That string names two things: the AWS region, which the example takes from the same `$AWS_REGION` variable as the hostname `bedrock.$AWS_REGION.amazonaws.com`, and the service, `bedrock`. The credentials themselves travel separately, with the key pair in `--user` and the session token in the `x-amz-security-token` header.